Better prioritization in a meeting prep doc comes from requesting the "top three" points instead of a dump of everything, according to Anthropic's product guide for Claude Cowork. A sample request there asks for "the three things I should go in knowing and the two open questions to raise." Users are further advised to give Claude Cowork the names of the people involved, the topic and the timebox, and to state specifically which decision the meeting concerns, since that makes the synthesis more useful.